**Quickest way to get the phone app from inside Claude Code?**

Type this in any Claude Code session:

```text
/mobile
```

Claude Code then displays a QR code pointing at claude.ai/mobile. Scan it with your phone, and that page sends you to the app store that matches your device, where you can install the Claude app for iOS or Android. The commands `/ios` and `/android` behave just like `/mobile`, so it makes no difference which of the three you remember: each one shows the same QR code, and the link picks the correct store.